**Worked Example: From a Meeting to a Reply with Fyxer**

Consider a project lead who attended a planning meeting and now has an email from a colleague asking what was agreed. The lead has added Fyxer, a plugin from the Claude marketplace that searches the user's inbox and writes replies in the user's own voice. The steps below use only the capabilities that Fyxer's listing describes.

First, the lead asks Claude a question such as "What did we decide about the launch schedule?" Fyxer supports questions that span the inbox and meeting notes together. Decisions are one of the three things the listing says such questions can bring out, along with action items and key discussions.

Second, to check the details, the lead asks for the meeting itself. Fyxer can pull up meeting summaries, and it can pull up transcripts as well.

Third, the lead turns to the colleague's email. The lead doesn't write the message but tells Claude the gist: confirm the agreed schedule and mention the follow-up tasks. Fyxer's listing says that describing what you want to say gets you a reply drafted in your voice, ready to send.

The sequence covers both halves of the plugin's tagline, "Search your inbox, and draft replies in your voice." The first two steps retrieve information, and the last produces a draft.